Researchers at an energy company finish logging in on the corporate page, yet Claude Desktop on 3P rejects the return trip and Workforce Identity sign-in to Vertex AI never completes. Their login passes through a second company host before it returns to the app.

Claude Desktop accepts the authorization URL's host as the referrer of the sign-in callback. When it rejects a callback because of its referrer, the app log names the rejected host. The administrator adds that hostname to `additionalRedirectReferrerHosts` in the `inferenceVertexWorkforceOidc` object (since version 1.10628.0), which describes the organization's OpenID Connect provider. The attribute is a string of space-separated hostnames that are also accepted:

```json
{
  "inferenceVertexWorkforceOidc": {
    "clientId": "<client ID>",
    "issuer": "https://idp.example.com",
    "additionalRedirectReferrerHosts": "mfa.example.com sso.example.com"
  }
}
```